**Files, batches, Skills and tracing in the Anthropic managed Google Cloud offering**

The Files API and batch processing are available on Claude Models on Google Cloud (Anthropic managed), Anthropic's Claude API reached through a Google Cloud project. Agent Skills are supported in both custom and pre-built form. For content, the offering has PDF support, vision (images), citations, search results and multilingual support. It also lists token counting, data residency, SDK middleware and OpenTelemetry, which covers API tracing and SDK tracing. None of these is labeled beta. Look under **Availability** on a feature's page for the models that support it.